**I like the idea of sandboxing Claude Code's shell commands, but my builds write outside the project folder and download from a package registry. Am I stuck with the defaults?**

No. After you turn on Bash sandboxing with `/sandbox`, you can allow the folders, websites, and programs that your work needs. The "Set up Bash sandboxing" guide in the Claude Code docs shows how.

Your build touches two of the defaults. Sandboxed commands can write to the folder you started Claude Code in and to a temporary folder that Claude Code creates, and writes elsewhere can fail. Claude Code can also ask you before a command connects to a website or server you haven't allowed, such as a package registry. Allow the output folder and the registry that your build uses.